**Q: I'd love to run Claude Code in our CI pipeline on my subscription, but the runner has no browser to log in with. Is there a way around that?**

Yes, generate a long-lived token with this command:

```bash
claude setup-token
```

It produces an OAuth token that lasts one year, intended for CI pipelines, scripts and other environments without interactive browser login. The token authenticates with your claude.ai account, so you need a plan that includes Claude Code, such as Pro, Max, Ultra, Team or Enterprise. Supply it through the `CLAUDE_CODE_OAUTH_TOKEN` environment variable. Note its limits: it can't establish Remote Control sessions or fetch claude.ai connectors, and bare mode (`--bare`) doesn't read it.